**A PHP client built with both a key and a token now throws**

PHP code that gave the Claude API client an API key and an authentication token at once used to send two headers: `X-Api-Key` carried the key and `Authorization` carried the token. After an upgrade to the PHP SDK release for API version `2026-10-21`, that construction fails with the message "Pass at most one of `apiKey`, `authToken`, or `credentials`. Received `apiKey`, `authToken`." The exception is `\InvalidArgumentException`, thrown by `Anthropic\Client` whenever more than one of those three arguments is supplied. Keeping a single argument fixes it.

```php
$client = new Client(authToken: $token);
```